A Workload Identity Federation (WIF) federation rule created with one `workspace_id` may later need to mint tokens in more workspaces. In the Claude Admin API, that is handled by the rule's workspaces subresource: `GET` and `POST` on `/v1/organizations/federation_rules/{rule_id}/workspaces`. Removing a workspace uses `DELETE` on `/v1/organizations/federation_rules/{rule_id}/workspaces/{workspace_id}`. Unlike the rules list itself, this list is not paginated, so a single `GET` returns the full set.